A PHP developer who wants an agent ID and version number to hand to Claude Managed Agents sessions gets both by creating the agent. Its label, model, system prompt and tools are supplied as PHP named arguments, and the result carries `id` and `version` properties. The PHP SDK method for this is `agents->create()` on the beta client.

```php
// $tools is an array of tool definitions built beforehand
$agent = $client->beta->agents->create(
    name: 'Coding Assistant',
    model: 'claude-opus-5-6',
    system: 'You are a helpful coding assistant.',
    tools: $tools,
);
echo "{$agent->id} v{$agent->version}\n";
```